Will a tunnel's tokens be revoked automatically when the tunnel is archived? For an MCP tunnel in Claude Enterprise they won't, which makes revocation a separate manual job done ahead of archiving. It belongs to an Owner (Owner or Primary Owner), who opens **Organization settings > Tunnels** at claude.ai/admin-settings/tunnels and picks the tunnel. Every token shown on that page has its own three-dot menu, under both **Connect tokens** and **Setup tokens**, and the command to choose in each menu is **Revoke**.